**Applying changes to `egress.allowed_hostnames`**

`egress.allowed_hostnames` is the self-hosted Claude Managed Agents server setting that lists the only hosts its egress gateway connects to. The gateway is the proxy that sandboxes use to reach the internet. Adding a host to the list takes a second step, which is applying the change. With Docker Compose, run:

```bash
docker compose up -d
```

With Kubernetes, use the procedure for applying a change to the server's settings file.